**Q: Two scripts, same profile. One exports `ANTHROPIC_PROFILE`, the other passes `--profile` to `ant`. With my API key in the shell they authenticate differently. Bug?**

That is expected behavior. `ANTHROPIC_PROFILE` ranks third in the Anthropic SDK's credential order, below `ANTHROPIC_API_KEY` and `ANTHROPIC_AUTH_TOKEN`, so an exported key wins over the profile that the variable names.

The `--profile` flag of the `ant` CLI sits outside that order. With the latest version of `ant`, API requests that use a profile passed through the flag ignore three variables: `ANTHROPIC_API_KEY`, `ANTHROPIC_AUTH_TOKEN` and `ANTHROPIC_BASE_URL`. Your flag-based script therefore disregards the key. To let the variable-based script reach its profile, unset the key there instead of blanking it.